**A verdict or an output: picking the right ID key in a Ruby reply**

Replies to tool activity in a Claude Managed Agents (beta) session come in two kinds, so start by asking what you are sending. If it is a verdict on a paused call, the hash has a `result` of `"allow"` or `"deny"`, its type is `user.tool_confirmation`, and the paused event's id goes under `tool_use_id`. If it is what your own custom tool produced, the hash has a `content` array, its type is `user.custom_tool_result`, and the id of the `agent.custom_tool_use` event goes under `custom_tool_use_id`.

```ruby
verdict = {type: "user.tool_confirmation", tool_use_id: event.id, result: "deny"}
```